**Changing when Claude Code auto-compacts**

*Auto-compaction kicks in at a point I don't like. Adjustable?*

It is. Run the `/autocompact` command with a token count:

```
/autocompact 500k
```

The number sets how full the context window gets before Claude Code runs its automatic compaction pass, the step that replaces the conversation history with a structured summary. This setting is known as the auto-compact window. A smaller count makes compaction come earlier, and a larger one pushes it later. If you leave it alone, the trigger point depends on your model and configuration. `/autocompact` controls timing; to compact right now, run `/compact` instead.